**Need a copy-paste command: pull a SPIRE token for Anthropic's audience and print its claims as JSON.**

This pipeline fetches a JWT-SVID (SPIRE's signed workload token) and decodes it, so you can compare it with your Claude API federation rule:

```bash
spire-agent api fetch jwt \
  -audience https://api.anthropic.com \
  -socketPath /run/spire/sockets/agent.sock \
  -output json \
 | jq -r '.[0].svids[0].svid' \
 | jq -rR 'split(".")[1] | gsub("-";"+") | gsub("_";"/") | @base64d | fromjson'
```

With `-output json`, the agent returns a two-element array containing the SVID response and the bundle response, which is why the first `jq` starts at `.[0]` to extract the bare token. The second `jq` decodes the payload segment. Run it from a process that SPIRE attests, since an unattested host shell returns `no identity issued`. SPIRE versions without `-output` print a labeled block instead of JSON.